**Q: Two quick ones on the Anthropic Python SDK: can a custom tool's input schema just be a plain map, and do the OpenTelemetry spans say anything about refusals?**

Yes to both, and both came in version 2.21.0 of the Anthropic Python SDK, released on 2026-12-14.

On the first, the SDK's types began to accept a plain map for a custom tool's input schema, the schema that describes the input that the tool takes. On the second, the client added the refusal category to its OpenTelemetry spans, so the category of a refusal appears in your tracing data. Upgrade to 2.21.0 if your installed version predates these changes.